**Where does the commercial-legal plugin store what it learns about my team? Some settings file?**

It goes into a plain-English document and not a config file. The cold-start interview, which is the first-run setup conversation of the Commercial Counsel plugin in Anthropic's claude-for-legal repository, writes what it learns to this path:

```
~/.claude/plugins/config/claude-for-legal/commercial-legal/CLAUDE.md
```

That `CLAUDE.md` file describes your team, and every other skill in the plugin reads it before doing anything. When something about your practice needs to change, you edit this document directly.